A company that sells an AI drafting tool to law firms has a large client whose IT department runs everything in its own Google Cloud project. The client asks whether the storage behind the safety program can sit there as well, and whether it must also take on managing an encryption key, which it would rather skip.

Enterprise Frontier Safeguards (EFS) on Claude Platform fits this request. Under EFS, a platform's customer can hold their own bucket, in either Amazon S3 or Google Cloud Storage, so the law firm can use a Google Cloud Storage bucket. A client that runs on AWS could use an S3 bucket instead. A key of the customer's own is optional, which means the firm can hold the bucket without holding a key.